Olga administers a fleet of Windows laptops for an engineering consultancy. She distributes the company's Claude Code configuration through Windows policy, but many developers run Claude Code inside WSL. She has been planning a second distribution script just for those Linux environments.

Before writing it, she should look at the Claude Code setting `wslInheritsWindowsSettings`. It has WSL read managed settings from the Windows policy chain, which is where her configuration already lives. Managed settings are the settings an organization deploys.

The key is itself managed-only. Olga has to deploy it as part of the organization's managed settings, because the user file `~/.claude/settings.json`, the project file `.claude/settings.json` and the local file `.claude/settings.local.json` are all outside its scope. Asking developers to add it there is not the route.